The `calculator` tool function in the Claude Cookbook "Tool evaluation" notebook (September 10, 2025) hands back a string on both of its paths. On success, the Python code converts the computed value with `str(result)`. When evaluation throws an exception, an `except Exception` block catches it and returns `f"Error: {str(e)}"` instead of raising. The `eval` call shown is for demonstration, and production code should use something safer, such as a math expression parser.

```python
try:
    result = eval(expression, {"__builtins__": {}}, {})  # noqa: S307
    return str(result)
except Exception as e:
    return f"Error: {str(e)}"
```